"Cheaper, faster, and more capable than any small model we've shipped before" is how Anthropic introduced its new small model in the Claude changelog. The comparison is Anthropic's own claim, and it is made against the company's earlier small models. The model it describes is Claude Haiku 5.5, which developers name in a Messages API request with this ID:

```
claude-haiku-5-5
```